**Targets srt's proxy always answers with 400**

The proxy of the Anthropic Sandbox Runtime (srt) answers 400 and records a violation for certain request targets, whichever `ambiguousRequestTarget` mode is set. One is a target that is not origin form, an absolute `http(s)` URI, or `*` for `OPTIONS`. Another is a target with bytes that are not UTF-8. Inside a TLS-terminated tunnel, with or without `filterRequest`, a request that the runtime's own HTTP parser refuses gets the same treatment and ends the tunnel. Examples are a space, a malformed header, or a raw byte outside ASCII in the target.